Dynamic workflows are a case where agent-written code runs on the server in self-hosted Claude Managed Agents. The server, `cma-server`, never runs an agent's shell or file tools, which workers execute in your sandboxes. With dynamic workflows, however, agents write scripts that run in the server's own process, outside any sandbox. Workflows are on by default, so review how they run on your server.